**We reach Claude through Microsoft Foundry, and another team uses Google Cloud. Is thinking only on Anthropic's own API, or still experimental elsewhere?**

Both teams have it, and its status is stable. Thinking, the feature that lets Claude reason through a problem before it answers, is stable on each of these platforms:

- Claude API
- Amazon Bedrock
- Amazon Bedrock (bedrock-runtime)
- Claude Platform on AWS
- Claude Models on Google Cloud (Anthropic managed)
- Claude Models on Google Cloud (Google managed)
- Microsoft Foundry

The Google Cloud team is covered whichever variant they run, because the Anthropic managed and Google managed offerings are both on the list. None of these platforms has thinking in beta.